**Reusing a theory-of-change diagram from Claude chat**

A theory-of-change diagram that Claude drew inline in chat, showing a program's causal chain as boxes and clickable arrows, can be reused in two ways. Hovering over the chain brings up options to copy it as an image, which suits a slide. Asking Claude to turn the chain into an artifact suits a user who wants to reopen it later and click through the arrows again.